A storage administrator notices that some session pods vanish and leave their volumes behind, while others take the volume with them. She wants to know what decides this.

`cma-dispatcher` from anthropics/anthropic-cli watches the `worker` container of each session's sandbox pod. When the worker exits after the handoff of a work item, seen as a restart or a terminated state, the dispatcher asks the CMA API about the session.

The answer picks one of two outcomes. If the session has ended or is gone, the claim is deleted together with its Sandbox, pod and volume. Otherwise the dispatcher stamps `anthropic.com/last-active` on the claim and suspends the Sandbox. Suspending deletes the pod and keeps the volume, which explains the volumes she finds without a pod.